Joining text fragments, piecing together tool inputs and tallying usage from stream events is work that a Python application calling the Claude API should not do itself. The Python SDK already builds all three when the stream is opened through the `client.messages.stream()` helper. Events remain useful for live display, while the assembled result is fetched with `get_final_message()`. Here the tool calls are taken from that result:

```python
with client.messages.stream(
    model="claude-opus-5-6",
    max_tokens=64000,
    tools=tools,
    messages=messages,
) as stream:
    response = stream.get_final_message()

tool_uses = [b for b in response.content if b.type == "tool_use"]
```